Searching and reading sandbox files is the low-risk part of an agent's work, while running commands and modifying files is not. Claude Managed Agents (beta) gives both kinds of built-in tool the same default, under which calls run with no approval: `always_allow`. That suits `read`, `glob` and `grep`, which leave everything unchanged. For `bash`, `write` and `edit`, override it with `auto` (server evaluation). Go further, to `always_ask` (held for your approval), when a tool's effects beyond the sandbox are irreversible. `bash` also needs `always_ask` whenever your application relays end-user text.